Copying the company's standard storage template seems like the quickest route for an infrastructure engineer at a patent-search tool. The tool serves Claude through Amazon Bedrock, and the new bucket will receive one client's retained prompts and responses. The template locks new objects by default and rejects any upload that arrives without an encryption header.

Both defaults must come out before the bucket is used for Enterprise Frontier Safeguards (EFS). Deliveries fail when the S3 bucket has either of these:

* An Object Lock default retention
* A bucket policy that denies uploads without an encryption header

AWS accepts a bucket configured that way, so acceptance is no evidence that deliveries will work. The engineer has to inspect the settings directly. The rule applies to whoever holds the bucket and KMS key, whether the patent-search company as the platform or its client as the end customer.